**Where `claude_project_document_deleted` appears**

The string `"claude_project_document_deleted"` is how the Claude API's Compliance API confirms that a project document was deleted. It is a constant, and it arrives in the JSON body of a successful (200) response to `DELETE /v1/compliance/apps/projects/documents/{document_id}`. The field that holds it is named `type`, and the endpoint that returns it is Delete project document. Seeing this value means that the permanent hard delete went through.